**Our self-hosted Claude Managed Agents setup uses workload authorization grants. Does going back to the previous release touch those?**

It can, in two ways. Rolling back, which means returning to the release you ran before an upgrade, can lose the credentials that belong to your workload authorization grants. It can also bring back access that you had removed. Because of those two risks, grants have rollback rules of their own. Read the rollback rules for grants before you continue with the rollback of your self-hosted Claude Managed Agents deployment, rather than partway through it.